Mariam is a bench microbiologist who has watched colleagues use AI tools but has never tried one for her own work. She has only short gaps between incubations, so a week-long workshop is out of the question. The Claude Academy course AI Fluency for Scientists (beta) fits her schedule. It is written for working scientists in the life sciences, whether bench, computational or clinical, and it assumes no AI experience. The course has 40 lessons and takes about 3 hours in total. A single lesson runs 2 to 7 minutes, so she can finish one while a plate is in the shaker. Most lessons are hands-on exercises done in Claude. One caution if she hoped to add a credential to her CV: the course gives no completion badge.